Anthropic's feature eligibility table lists which API features each data handling arrangement covers. For legacy zero data retention (Legacy ZDR), coverage applies to the Claude Messages and Token Counting APIs, limited to the features that the table lists as eligible. For HIPAA readiness, the arrangement for protected health information, coverage applies to the Claude API at `api.anthropic.com`, again limited to listed eligible features. Both arrangements therefore apply feature by feature.